`change.patch` belongs in each non-baseline variant directory (`v<N>`) of a Claude app eval built with `/claude-api build-eval`. Its format is a unified diff, and its content is the set of edits made to harness files for that variant. One requirement applies to how it is produced: the diff must be cut against the user's real source paths. If the file is missing, the report's Harness Changes panel has no diff view.